**A brevity rule that costs more than it saves**

To lower spending, a developer drafts a 90-token rule for the system prompt of a Claude API agent that makes 12 requests per eval case. The rule adds 90 × 12 = 1,080 input tokens to each case. If the cost of those tokens exceeds the predicted saving, the candidate is disqualified and no eval round is needed to find that out. In a cost-focused eval hill-climb, this advance check is known as pricing the instruction.